**I want short status lines, not paragraphs, while Claude thinks. How do the `display` options differ in what the stream actually sends?**

On the Claude API, `display` decides what the `thinking_delta` events contain:

| `display` | Content of `thinking_delta` |
| --- | --- |
| `"titles"` | One thinking title per event that has text |
| `"updates"` | Text in progress update blocks; an empty string in reasoning blocks |
| `"summarized"` | The summary text, which some models send only after the reasoning ends |
| `"omitted"` | An empty string, in at least one event |

To show what Claude is working on, `"titles"` fits your case. Note that `"omitted"` doesn't remove the events: you still receive at least one delta, so your handler has to accept empty strings.